Counting activities in the Compliance API feed (GET `/v1/compliance/activities`) will not give a full total of files added to Claude Code sessions or of feedback sent about them, because only some of these actions are logged. When a user's added file is logged, the type is `ccr_session_file_added`. When a user's feedback to Anthropic is logged, sent with a portion of the transcript or with a model response's ID, the type is `ccr_session_feedback_submitted`.